# Five mistaken beliefs about running an EFS platform on Amazon Bedrock

Platforms that serve Claude to their own end customers through Amazon Bedrock can offer Enterprise Frontier Safeguards (EFS), which stores retained prompts and responses in an S3 bucket protected by a KMS key. The platform or the end customer holds that pair. Each belief below leads to a bad setup.

**"If we hold the bucket, any of our AWS accounts will do."** The bucket belongs in the account that makes the requests. Placed elsewhere, it can receive transcripts that omit your own system prompt and tool definitions.

**"A customer who holds the bucket sees the whole request."** Their transcripts exclude your system prompt and tool definitions.

**"User content is fine in the system prompt."** With a customer-held bucket and key, the customer's reviewers won't see anything placed there, so their users' content should stay out of it.

**"Fetching the eligibility list's ID shows that a customer qualifies."** The ID, which starts with `elst_`, only names the list. You download the list to your own systems and search it for the end customer. Your Anthropic account team has a script for that job, and you ask them when a customer doesn't appear on the list.

**"A departed customer's project can go to the next one."** A Bedrock project or a user profile (the record that identifies an end customer to Anthropic) is never reused for another end customer. Create a new project and keep its ID and ARN from the response:

```bash
aws bedrock create-project \
  --name example-co \
  --data-retention mode=aws_review \
  --region us-east-1
```